**Deploying from Claude: before and after the Deploy to Vercel skill**

Vercel is a platform for building and deploying web applications and agents. It was among the first companies to build a skill, meaning packaged know-how an agent can use, for Claude's directory. That skill is Deploy to Vercel, shipped for Claude Code and Claude Desktop. The comparison below follows the account that Andrew Qu, Vercel's Chief of Software, gave to Anthropic.

| | Before the skill, with any deployment provider | With Deploy to Vercel |
|---|---|---|
| Starting point | An idea turned very quickly into a prototype or design | Work already in Claude |
| Getting it online | A lot of time spent downloading a zip, signing up for a new account and figuring out how to deploy | Saying "I want this on the web" and instantly getting back a shareable link |
| Account | Signing up came before deploying | The link can be claimed into the user's own Vercel account later |

Qu gave two reasons for moving early. Vercel has always wanted less time between an idea and production, and people already do most of their creative process in Claude, so it made sense to meet them there.

The deploy skill is one of several related efforts. For Claude Code, Vercel ships a Vercel plugin that bundles the Vercel MCP, skills for Vercel's libraries and platform, and built-in sub agents. Qu does not see skills, MCP and memory as replacements for each other; in his view, they all give coding agents more context. He also built skills.sh, a registry on Anthropic's open Skills spec, where developers find and install agent skills and take a local copy into their codebase.